The `strict` property enables strict tool use on the Claude API, making Claude's tool inputs follow the tool's JSON Schema. Set it to `true` at the top level of the tool definition, next to `name`, `description`, and `input_schema`:

```json
{
  "name": "get_weather",
  "description": "Get the current weather in a given location",
  "strict": true,
  "input_schema": {
    "type": "object",
    "properties": {"location": {"type": "string"}},
    "required": ["location"],
    "additionalProperties": false
  }
}
```